**How the nda-review skill checks NDA clauses without holding opinions**

The nda-review skill belongs to the commercial-legal plugin in Anthropic's claude-for-legal GitHub repository. It sorts inbound non-disclosure agreements (NDAs) into three buckets. GREEN should need only a signature, YELLOW needs a lawyer's eyes on one or two specific things, and RED stops before anyone wastes time. The skill states no position on any NDA term. Positions live in the team's playbook, kept in `~/.claude/plugins/config/claude-for-legal/commercial-legal/CLAUDE.md`, and the skill supplies only the categories to examine.

Residuals clauses show the pattern. A residuals clause lets the receiving party use information retained in unaided memory. The wording can be narrow, limited to "unaided memory", or broad enough to cover notes or copies. Whether either version is acceptable, and under what conditions, is a playbook question. The skill tells Claude to apply the playbook and to ask the user if it doesn't address residuals.

Term and survival involve three questions: how long the initial term runs, how long the confidentiality obligations survive after the term ends, and whether trade secrets are carved out with longer protection. Claude is told to apply the team's position and to ask when the playbook leaves one of the three uncovered.

Restrictive covenants are limits on the receiving party's other dealings. The check covers employee and customer non-solicits, non-competes, exclusivity, and any restriction on who else the receiving party can engage with. A silent playbook again means asking, and the skill gives its reason: these covenants are jurisdiction-sensitive and the team's posture matters.

The same restraint applies to results. The skill does not make the call on YELLOW items. It surfaces them for a human to decide.